**A tool name in the policy doesn't match a colleague's**

While comparing configurations with another office, Yuki, who administers a third-party deployment of Claude Desktop, saw that her list of switched-off tools used one name for a goal tool and her colleague's used another. She worried that her entry had gone dead.

The tool had been renamed in two settings. For third-party deployments, Claude Desktop v6.6395.0 (2026-11-17) changed `builtinToolPolicy` and `disabledBuiltinTools` to use the tool name `SetGoal` in place of `ProposeGoal`. Entries that say `ProposeGoal` are still accepted.

Yuki's existing `ProposeGoal` entry in `disabledBuiltinTools` therefore keeps working, and the update forces no edit. When she writes a new entry in either setting for v6.6395.0, `SetGoal` is the name to use, and it is the name her colleague's newer configuration already shows.